**If Zoom sends my Team Chat bot an event type I haven't coded for, I can just leave it out of the `switch`, right?**

Leaving it uncovered is the pattern to avoid. The Team Chat webhook guide in the partner-built Zoom plugin for Claude warns that a handler missing the `default` case crashes on new events. It recommends a `default` branch that logs the unsupported event and still returns status 200 with `{ success: true }`. You don't need a case for every event name, but you do need this fallback:

```javascript
switch (event) {
  case 'bot_notification':
    return handleBotNotification(payload, res);
  default:
    console.log('Unsupported event:', event);
    return res.status(200).json({ success: true });
}
```